# Troubleshooting: per-user Claude Tag rows add up to less than the total

**Symptom:** You grouped Usage and Cost Analytics API data (Claude Enterprise plan) by `claude_tag_user_id` to see what Claude Tag, Claude in Slack, spent per person. The sum falls short of your Claude Tag total, or some people are absent.

**Check 1: Which endpoint did you call?** `/v1/organizations/analytics/cost_report` retains only the top 100 combinations in each time bucket and does not warn you about the ones it leaves out. Larger organizations can lose people this way. Switch to `/v1/organizations/analytics/cost`, which is in beta and needs `anthropic-beta: analytics-usage-cost-2026-08-24` on each request.

**Check 2: Did you stop after one response?** A cost endpoint response with `has_more` set to `true` is incomplete. Reissue the request with `page` set to that response's `next_page` value until all rows are in.

**Check 3: Did you discard the null row?** `group.claude_tag_user_id` can be null, which marks spend that has no attributed user. This is expected, and it is why per-user rows can sum to less than the total. Examples of what it holds:

- `monitoring` spend, the channel session's own work
- `proactive` spend, work Claude began on its own in a thread started by Claude, another app or a bot
- scheduled routines whose creator can't be identified (a routine's spend otherwise goes to the person who set it up)

**Check 4: Did a lookup drop rows?** Non-null values are Slack user IDs, such as `U0123ABCDEF`. They are not claude.ai user IDs, so a join against claude.ai user IDs uses the wrong key.